A dull bug that nobody has felt like chasing, such as a flaky test, makes a good starting point for someone trying Anthropic's coding agent for the first time. The developer names the file and asks for the cause, for example "the test in [file] is flaky — figure out why," with [file] replaced by the actual test file. A postponed, tedious bug of this kind is the recommended first job to hand to Claude Code.